Anthropic's Founder's Playbook advises founders in the Launch stage, when a startup turns early traction into repeatable growth, to build the compliance workstream into their development cycle rather than running it as a one-time project. The playbook's reason is that compliance documentation needs to be continually maintained and updated. This step comes after the founder has assessed the codebase's current security and compliance status with a Claude Code scan.